**Q: We're weighing Claude's ClinicalTrials.gov connector for our pharma company. Beyond patient recruitment, which teams would get something from it?**

Several groups would:

- **Pharmaceutical and biotech companies** analyze competitor pipelines and benchmark study designs and endpoints against industry standards.
- **Protocol writers and clinical operations teams** benchmark endpoint selection, design eligibility criteria from prior study standards and estimate feasible enrollment timelines.
- **Regulatory affairs professionals** verify trial registration compliance for FDA-regulated products and find precedent trials for regulatory strategy.
- **Medical affairs teams and health economists** identify gaps in clinical evidence for specific indications and support payer value dossiers with clinical trial data.